**I assumed "Delegation" in the AI Fluency Framework means handing off as much as possible to the AI. Is that the idea?**

No. In the AI Fluency Framework, taught in Claude Academy's "AI Fluency: Framework and Foundations" course, Delegation is the competency of deciding what work to do with AI and what work to do independently. Choosing to handle a task yourself is as much a part of that decision as choosing to bring AI in.

Delegation also stresses that your own expertise and judgment remain the foundation of effective AI collaboration. It is one of four core competencies, called the 4Ds, alongside Description, Discernment, and Diligence.